**How to create and send a diagnostic report from Claude Desktop on 3P**

When installation or setup of Claude Desktop on third-party (3P) fails, generate a diagnostic report before you request support. The report is a `.zip` file that you create on the machine that has the problem.

1. On the affected machine, open **Help → Troubleshooting → Generate Diagnostic Report**.
2. Click **Export to file**.
3. Choose where to save the `.zip` file.
4. Open the `.zip` file and review the files inside it.
5. Send the `.zip` file to your Anthropic representative.

If Claude's window is empty, the procedure is shorter. The same menu item opens the save dialog directly, so you go from step 1 to step 3.

**What the report holds**

The report gathers what an investigation needs: the configuration state, the application logs, and details about the environment. Conversations are not part of it.

**Why step 4 matters**

Leaving out conversations doesn't remove every trace of a user's work. A log line can quote text from a file, from a message, or from a tool's output. Log lines can also name items such as files, folders, chats, and tasks.

The app does mask some details. Masking applies to text that matches a known pattern, such as an email address or a common access token format. A folder name or a quoted sentence may match no such pattern, so read through the files yourself before the report leaves your hands.